A car-repair advice app has one logging helper that records an identifier for every Claude call. It works on the diagnosis screen. It throws `AttributeError` on the chat screen, where text appears as it is written, and again when handed a single content block.

In the Anthropic Python SDK, where you read the request ID depends on the call. `_request_id` belongs on the top-level object, such as the message from `client.messages.create()`. Reading it on a nested object, or on a message built from a stream, raises `AttributeError`. Inside a `with client.messages.stream(...) as stream` block, read `stream.request_id` instead.

```python
from anthropic import Anthropic

client = Anthropic()
messages = [{"role": "user", "content": "Why do my brakes squeak?"}]

message = client.messages.create(
    max_tokens=1024, messages=messages, model="claude-opus-5-6"
)
print(message._request_id)

with client.messages.stream(
    max_tokens=1024, messages=messages, model="claude-opus-5-6"
) as stream:
    print(stream.request_id)
```

Note the spelling: the stream's attribute has no leading underscore.